An app that records a model name for every streamed reply cannot assume that the model which produced the first words also produced the last. After some text has been delivered, a refusal can lead the API to bring in a second model that continues the same response. That mid-stream switch is the handover in server-side fallback, a beta feature of the Claude API (header `server-side-fallback-2026-07-01`) that retries refused requests within a single call. Any label or log entry about authorship depends on noticing it.